About 220 hours against roughly 2,600 for manual translation, stated as 90% fewer engineering hours, is the headline result in Anthropic's case study on Caylent. The same project brought projected database costs down 77%, and its active stored procedures were translated 66% faster than general-purpose AI tools had managed without Caylent's system. The project was the software company Arborgold's database migration, carried out with the Claude-based Caylent Accelerate.